A 400 error saying "bound to a different conversation" can show up when a new Claude API message thread (beta) is created with a changed `system` or `tools`. On a model with preserved thinking, that change invalidates the reasoning blocks produced earlier. The fix has a cost: the model answers without its prior reasoning. Remove the existing `thinking` and `redacted_thinking` blocks from the create request, and keep them out of subsequent replays too.